The wealth projection is one of three further reads that the portfolio-rebalance-review skill, in Anthropic's Claude for Financial Advisors plugin, can offer an advisor at the end of a review. It comes from the analytics platform's projection read and takes the form of percentile bands simulated from forward assumptions, run on the portfolio that Step 2b of the skill built. The skill requires it to be labeled as a hypothetical range, and never as a forecast or a plan result.